A secondary school teacher runs a media literacy club, where students bring in rumors they have seen about Taiwan. He is looking for a Claude add-on that has something built for verifying claims.

The CNA TAIWAN NEWS connector (中央社新聞), which lets Claude query the proprietary database of Taiwan's CNA, includes three tools that begin with `fact-check-`:

```
fact-check-guide
fact-check-publish
fact-check-review
```

The Claude marketplace listing names `fact-check-guide`, `fact-check-publish` and `fact-check-review` without describing what each one does. It does state that fact-checking reports are among the publicly available third-party information the connector draws on, and that answers can be traced back to original news articles. The teacher would need an active account, since a subscription plan must be registered before use.